Status 529 has two possible meanings when a Claude request with a JSON output schema fails before Claude runs. As `overloaded_error`, it can signal that the API is busy compiling schemas, and the request should be retried later. On Amazon Bedrock and Claude Models on Google Cloud (Google managed), a 529 also stands in for the 429 `rate_limit_error` that reports an organization's share of compile time is used up. Some structured outputs rules differ on Claude 5.5 and earlier models.